**`$.fs.write` in the Claude Code mods API**

`$.fs.write` is the mods API method a Claude Code mod uses to write a file, and it isn't atomic. It replaces the file's content in place, which means a different process may read the file while it is only partly written. For data that several Claude Code sessions change, use `$.store` in place of a file written with `$.fs.write`.